**Is the API delete for a Claude Tag channel a lighter version of what an owner does in claude.ai? I assumed the UI did the "real" removal.**

No, they are the same removal. Deleting a Slack channel through the Claude Tag API does what an organization owner does when removing that channel in claude.ai. It deletes data from Claude Tag, including the channel's settings, sessions, and memory, and it can't be undone. The Slack channel and its messages stay as they are.

Two access conditions apply. The Claude Tag API is in beta, with the beta header `experimental-claude-tag-2026-10-21`, and it is available to Claude Enterprise organizations only.